`between_tools`, a value for `thinking.type` on the Claude API, works on exactly one model, Claude Sonnet 5.5, where it turns thinking off at `high` effort or lower. A model that does not accept the value answers with a 400 `invalid_request_error`:

```text
"thinking.type.between_tools" is not supported for this model.
```

Resolve it by sending a thinking type that the target model does accept. On a model that always thinks, such as Claude Sonnet 5.6, the message continues with advice to use adaptive thinking and low effort.